Getting figures from Rystad Energy's proprietary datasets, including UCube, PowerCube and other product cubes, can be done by asking analytical questions in plain language within a Claude conversation. These datasets are Rystad's data cubes, and the link between them and Claude is meant for extracting data intelligence across all energy markets. The plugin that provides this link appears in the Claude marketplace under the name Rystad Energy - Ask Data.